"Claude for Marketing Ops and Analytics" is an Anthropic webinar available on demand. Its two speakers both work on Anthropic's marketing team: Ian Chan, in Marketing Operations & Analytics, and Annabel Custer, in Campaign Operations. In the session they show the Claude Cowork workflows that they run every week.